**Managed-auth fields: null versus 0**

The managed-auth fields of Get Connector Usage (`GET /v1/organizations/analytics/connectors`; Claude Enterprise, `read:analytics` scope) are `managed_auth_distinct_user_count` and `individual_auth_distinct_user_count`. They are null, never 0, when managed-auth reporting is not enabled for the organization, when the value cannot be attributed to the row, when neither credentialed requests nor managed-token mint events (a managed credential provisioned for a user's connector use) were observed that day, or when the day is before 2026-07-01. That data is forward-only, with no backfill. Once credentialed requests or mint events are observed and attributed, both fields populate, and an empty bucket reports 0.